# Briefing: Request Types and Response Types for Managed Agents on Amazon Bedrock

Several settings in the beta Claude Managed Agents API for Amazon Bedrock come as a pair of types. The name ending in `Params` specifies the setting, and the name without that suffix describes what the API returns.

**Tools.** The tools array of an agent takes `BetaManagedAgentsBedrockAgentToolParams`, and responses carry `BetaManagedAgentsBedrockAgentTool`. Both are unions of four kinds: agent toolset, MCP (Model Context Protocol) toolset, custom tool and memory toolset.

| Kind | Request | Response |
|---|---|---|
| Agent toolset | `BetaManagedAgentsAgentToolset20260401Params` | `BetaManagedAgentsAgentToolset20260401` |
| MCP toolset | `BetaManagedAgentsMCPToolsetParams` | `BetaManagedAgentsMCPToolset` |
| Custom tool | `BetaManagedAgentsCustomToolParams` | `BetaManagedAgentsCustomTool` |
| Memory toolset | `BetaManagedAgentsMemoryToolset20261030Params` | `BetaManagedAgentsMemoryToolset20261030` |

**Multiagent orchestration.** The configuration takes the form of a coordinator. It is sent as `BetaManagedAgentsBedrockMultiagentCoordinatorParams`, and the agent returns the resolved configuration as `BetaManagedAgentsBedrockMultiagentCoordinator`.

**Gateway MCP servers.** For an MCP server connection through a gateway, the request side is `BetaManagedAgentsAWSAgentCoreGatewayMCPServerParams` and the response side is `BetaManagedAgentsAWSAgentCoreGatewayMCPServer`.

**Execution identity.** This is the AWS IAM (Identity and Access Management) role that a session runs as. Requests specify it with `BetaManagedAgentsAWSRoleExecutionIdentityParams`. Responses show `BetaManagedAgentsAWSRoleExecutionIdentity`, an object with two fields: `type`, whose value is `"aws_role"`, and `role_arn`, a string containing the ARN (Amazon Resource Name) of the IAM role.